Profile pictures, names, and email addresses of an organization's users on Claude Platform aren't encrypted with the customer's key. Neither are ratings or comments that a member opts to submit from the Claude Console. With customer-managed encryption keys (CMEK) in place, Anthropic's key still encrypts this account data and these submissions. The submissions go through the **Feedback** option, and there is no setting to disable it.